**Approved (MCP connector status)**

**Approved** on an MCP connector in the Claude directory's developer portal means that Anthropic approved the listing and it isn't in the directory yet. The connector goes live when someone who can edit the listing selects **Publish**. Editing has a cost at this stage: a listing that is edited before it is published returns to draft for another review.